**Q: Legal-builder-hub is the very first claude-for-legal plugin I'm setting up, so there's no company profile yet. What happens then?**

The interview creates one. When `~/.claude/plugins/config/claude-for-legal/company-profile.md` is missing, the cold-start interview of legal-builder-hub, a plugin in Anthropic's anthropics/claude-for-legal repository, treats itself as the first plugin you have set up. It tells Claude to ask the company questions and write your answers to that shared profile, following the template at `references/company-profile-template.md` in the plugin root. Claude then continues with the plugin-specific questions. It is also told to let you know about the saved file with this message: "I've saved your company profile — the other legal plugins will read it and skip these questions."